Nobody at a construction-scheduling software firm remembers asking for it, yet records of Anthropic staff views exist for the workspace behind its site-report summarizer. The workspace for its bid-drafting tool has none. The organization has Enterprise Data Controls and uses Claude Platform on AWS.

This pattern fits how Access Transparency, the feature that records those views, can start. Organizations with Enterprise Frontier Safeguards or Enterprise Data Controls do not need to request it. On Claude Platform, Claude Platform on AWS and Claude Models on Google Cloud (Anthropic managed), it turns on automatically for a workspace when certain steps are taken in that workspace.

Workspaces where it is not on get no records. The developer should therefore check whether it is on for the bid-drafting workspace before reading the silence as an absence of views.